**Why token counts from Claude traces can't back an invoice**

Figures summed from Claude's beta OpenTelemetry spans can run high or low. They run high when a span arrives twice, since delivery from the Claude API to a Console telemetry destination (your registered OTLP endpoint) is at least once. They run low when a trace was not sampled or the destination was disabled, because those spans are dropped. Do not bill from them. For accounting, and for checking any cost view built from spans, use the Usage and Cost API.